**Design note: moving from the legacy US-only opt-out to Claude's geo controls**

*Background.* The legacy global routing opt-out was one organization-level switch. With it on, all Claude requests were restricted to US-based infrastructure.

*Replacement.* Two mechanisms took its place. The `inference_geo` parameter picks `"us"` or `"global"` on each API call for Claude 4.6 and later models. Workspace settings in the Claude Console apply a policy to every key in a workspace: `allowed_inference_geos` lists the permitted geos, and `default_inference_geo` is used when a request omits the parameter.

*State after migration.* Workspaces of opted-out organizations were converted automatically to these values:

```json
{
  "allowed_inference_geos": ["us"],
  "default_inference_geo": "us"
}
```

Nothing in application code has to change and no action is required. Requests made with the workspace's keys keep running in the US, and pricing for legacy models is unaffected.

*Option: global routing.* If US-only inference is no longer required, include `"global"` among the allowed geos and set it as the default:

```json
{
  "allowed_inference_geos": ["us", "global"],
  "default_inference_geo": "global"
}
```

This gains the performance and availability benefits of global routing, while individual requests can still ask for `"us"`.

*Batch jobs.* The Batch API accepts `inference_geo`, and the value is set per request inside a batch. One batch may therefore mix both geos when the workspace allows both.

*Non-goal.* Splitting traffic doesn't add throughput allowance, because rate limits are shared across all geos.